**Q: We've had a CLAUDE.md in our Claude Code repo for a bit. How do we tell whether it's helping?**

Track one leading indicator and one lagging indicator for CLAUDE.md, the context file Claude reads at the start of every session.

The leading indicator, which gives the earlier signal, is how often Claude repeats a mistake that CLAUDE.md should have caught. Corrections and other changes to the file should be tracked in Git history, which gives you the record of what was added and when.

The lagging indicator, which shows results later, is the time it takes a new team member to reach their first merged pull request (PR). You take that figure from PR history.